A window cleaning company lets homeowners get a price through its chatbot on the Claude API. In test runs the bot sometimes produces an estimate when the customer only asked about scheduling, and once it priced a two-story house as a bungalow. The developer needs a metric that catches both mistakes.

Content generation effectiveness does this. For a Claude support chatbot, it measures how successfully Claude determines when to generate informational content and how relevant that content is. In Anthropic's car insurance example, that means checking how well Claude identifies the moment for a quote and how accurate the quote is.

The target is 100 percent accuracy, because this information is vital to a successful customer interaction. For the cleaning company, each test conversation gets two checks: whether an estimate was called for at that point, and whether it was right.